A dashboard that treats every listed thread as a subagent will show one entry too many in Claude Managed Agents (beta), because the result of `GET /v1/sessions/{sid}/threads` also contains the primary thread, where the coordinator's trace appears. Filter it out by looking for the thread whose `parent_thread_id` is null. To separate the threads working for a dynamic workflow run from the rest, check a second field: only those threads have a non-null `workflow_run_id`, and all others have it set to null.